`workflow_run.status_running` can arrive more than once for the same run in Claude Managed Agents (beta). The first occasion is the workflow run's start, which may be a while after `workflow_run.created`. A further one is a resume after a pause at the budget. Two caveats apply: resuming after an interrupt might not produce the event, and a run that is idle from the start might receive `workflow_run.status_idle` before it. The event includes `workflow_run_id` and reaches the session's stream when the agent has dynamic workflows on.